**Q: My teaching load is heavy this term. How much time would I need to set aside for Claude Academy's AI course for teachers?**

Plan on about 1.5 hours. AI Fluency for educators, the Claude Academy course for faculty, instructional designers, and education leaders, consists of 4 lessons and 1 quiz. That makes it the shortest of the three "Start here" courses in the Claude for higher education collection, since Claude 101 takes about 2.5 hours and AI Fluency for students takes about 3 hours. In those 4 lessons the course helps you apply the 4D AI Fluency framework to course design, learning materials, and teaching practice.